**Conditions for sending `thinking: {"type": "between_tools"}`**

`between_tools` is the thinking type that turns off up-front thinking on Claude Sonnet 5.5, a model that rejects `"disabled"`. Two conditions apply: the model must be Claude Sonnet 5.5, and effort must be `high` or below.

```json
{
  "thinking": {"type": "between_tools"},
  "output_config": {"effort": "high"}
}
```

On any other model, the Claude API returns a 400 `invalid_request_error` starting with `"thinking.type.between_tools" is not supported for this model.`